**`magic_link_login_initiated`, `magic_link_login_succeeded`, `magic_link_login_failed` (Compliance API)**

These three activity types cover magic link sign-in, where a user signs in through an emailed link, in the Compliance API feed at GET `/v1/compliance/activities`. `magic_link_login_initiated` records that a user requested a magic link sign-in email. `magic_link_login_succeeded` records that a user successfully signed in with a magic link email. `magic_link_login_failed` records that a magic link sign-in attempt failed.